Two consultants are setting up the Claude for Office add-in for a client that has never deployed it. One wants the simple list of switched-off features because it is short; the other wonders whether that list is on its way out and whether they will have to redo the work later.

The access-policies command of the claude-for-msft-365-install plugin addresses both points. It says new deployments should start with `access_policies`, the JSON list of allow/deny statements. It also says `disabled_features`, the flat list that turns a feature on or off for everyone, remains supported for the simple flat case. Starting with `access_policies` loses nothing, since anything that fits in `disabled_features` can be written as a `deny` statement with no `resource`, and a `resource` can be added when a rule needs to depend on the document.